**Q: Our support bot carries a long product manual in its system prompt, and customers' questions change on every call. Will caching make each whole request cheaper?**

Only part of it. Prompt caching on the Claude API targets context that you send over and over, and a manual of, say, 50KB in the `system` prompt is exactly that case. The first request pays full cost. On later requests the cached portion, your manual, is billed at the cheaper cache-read price, while everything outside the cache gets no such discount.

How much you save depends on how large the repeated part is and on which model you call, because the cache-read price differs by model. In the Python SDK, adding `cache_control={"type": "ephemeral"}` to `client.messages.create(...)` enables automatic caching of the last cacheable block.